An astronomy club's observing-guide bot sends every refused request to one hard-coded backup Claude model, together with the token from the refusal. Some of those retries fail with a 400 in this form, where `{model}` is the retry's model:

```text
fallback_credit_token: is not valid for model `{model}`
```

This is fallback credit (beta on the Claude API, header `fallback-credit-2026-07-01`) rejecting the model choice. The token credits what the first model read from its cache, but it works only with a permitted fallback model for that particular refusal, and the hard-coded backup isn't one. To keep the credit, the bot should send the retry to one of the permitted fallback models with the same token. If staying on the current backup matters more, the other option is to drop the token.